**The tidy-up script that ended the family-tree searches**

A genealogy site lets an agent search parish records in the background. Every night a script archives sessions that look quiet, and each morning some customers find that searches they had left on hold are over.

Those searches are workflow runs in Claude Managed Agents (beta): executions of a program that the agent writes to run many agents. Being idle, which means paused, doesn't protect a run. An idle run can end too, for example when the agent stops it or the session is archived.

A running run has five ways to end: its workflow completes, the agent stops it, it fails, its lifetime passes, or the session is archived. Since archiving ends runs in either state, the script should skip any session with a run that has sent `workflow_run.created` but not yet `workflow_run.status_ended`.